A freelance carpenter keeps two cards and a bank account in her digital wallet, with one delivery address for home and another for the workshop. Before she lets an assistant order sandpaper, she is curious which of those details it will see.

With Link, Stripe's digital wallet, connected, Claude Duet can see these details of her saved payment methods: the card type, the last four digits of the card or bank account, the nickname, and the expiration date. It can also see her shipping addresses. Claude isn't given her full credit card number (known as the PAN) or her bank account number. When she approves a purchase, Claude Duet pays with a one-time card that works only for that purchase.

Link is available only in Claude Duet, a research preview for Pro and Max plans in the US, and a US payment method is required.